There is no need to paste a file's text into the command when counting its Claude tokens with the `ant` CLI. The message content can hold the path, marked as a file reference:

```sh
ant messages count-tokens --model claude-opus-5-6 \
  --message '{role: user, content: "@./notes.md"}' \
  --transform input_tokens -r
```

The marker is the `@` in front of `./notes.md`. To pick the count out of the response, the command ends with `--transform input_tokens -r`. The result is specific to `claude-opus-5-6`, so `--model` should match the model planned for inference.